**Q: What have courts said an AI vendor must promise before confidential case material goes into its tool, and where does Claude stand?**

Two non-appellate decisions mark the line, as Anthropic summarized them in June 2026. *Morgan v. V2X* (D. Colo.) approved protective-order language that lets parties upload confidential information to an AI tool when the provider is barred by contract from training on, retaining, or disclosing that data beyond what is necessary to render the service. *Warner v. Gilbarco* (E.D. Mich.) stressed that sharing material with an adversary can waive work-product protection, while sharing it with a third party that owes a duty of confidentiality typically does not.

Anthropic considers that the right line and says its commercial terms for Claude are built around it. This is Anthropic's view and not legal advice, and other courts may differ.